A policyholder asks a Claude-powered insurance assistant to explain several coverage options, and the full answer will take a while to produce. If the chat window stays empty until generation finishes, the customer sits through the whole delay. Showing the text bit by bit lets reading begin early, which cuts the response time the customer perceives and can raise satisfaction and engagement. This progressive delivery is called streaming, and it is worth implementing whenever answers might run long.